An `org:admin` access token is the only credential that the Claude Admin API accepts on its service-account, federation-issuer, and federation-rule endpoints, which manage Workload Identity Federation. The token carries the `org:admin` scope and is sent in the `authorization: Bearer` header. A user needs the admin role to obtain one. The Admin API's other credentials, a Console Admin API key (`sk-ant-admin...`) and an organization-scoped personal or service account key, are not accepted on these endpoints.